**Q: I'm looking at Zoom Phone's outbound calling scopes and the names keep changing. How are they organized?**

They are split across four levels: account, site, user and common area. Each level has its own resource name, meaning the third part of a scope string such as `phone:write:site_outbound_calling_rule:admin`. The granular OAuth scopes reference in the Zoom plugin for Claude (anthropics/knowledge-work-plugins) uses these names:

```
account      outbound_calling_rule (reads: list_outbound_calling_rules)
site         site_outbound_calling_rule
user         user_outbound_calling_rule
common area  common_area_outbound_calling_rule
```

Account level is the odd one. Its resource has no level prefix, and its read scope switches to `list_outbound_calling_rules`. Site, user and common area each keep a single resource name for read, write, update and delete.